**Q: In Claude Managed Agents, the agent calls built-in tools, MCP tools and my own custom tools. With async tools enabled, do I have to execute all of them from Python?**

No. Your client executes only custom tools. In a session created with `async_tools={"type": "enabled"}`, read `evaluated_permission` on each `agent.tool_use`, `agent.mcp_tool_use` and `agent.custom_tool_use` event. With `ask`, start a confirmation thread, whichever of the three types it is. With `allow`, start a worker thread only for `agent.custom_tool_use`. With `deny`, run nothing. If a custom call carries any other value, raise an error rather than run it. Below, `confirm` and `run` are your own functions.

```python
is_custom = event.type == "agent.custom_tool_use"
if event.evaluated_permission == "ask":
    threading.Thread(target=confirm, args=(event,), daemon=True).start()
elif event.evaluated_permission == "allow" and is_custom:
    threading.Thread(target=run, args=(event,)).start()
elif is_custom and event.evaluated_permission != "deny":
    raise RuntimeError(f"Not running {event.id}: its permission is {event.evaluated_permission}")
```